The development box for a chess-coaching bot is a rented Linux machine that its developer reaches only over SSH. It has no desktop and no browser, so the usual sign-in for Anthropic's command-line tool has nothing to open. He would still like a saved login there while he experiments by hand.

The `ant` CLI for the Claude API has a flag for remote hosts without a browser:

```sh
ant auth login --no-browser
```

It prints the authorize URL in the terminal. He opens that URL on a device that has a browser, signs in, and enters the resulting code in the terminal, where `ant` accepts it. The result is an OAuth profile, a stored login with a short-lived token.

This remains an interactive login meant for development. Non-interactive workloads such as CI, servers and containers should use Workload Identity Federation.